A signature and nothing else, a lawyer's look at one or two specific points, or a halt before any time is wasted: these are the intended outcomes for non-disclosure agreements rated GREEN, YELLOW and RED respectively. The reasoning behind the scheme is that the bulk of inbound NDAs are unproblematic while a few contain landmines, so a sort taking under a minute lets legal read only the important ones. These goals belong to the `nda-review` skill of the commercial-legal plugin in Anthropic's claude-for-legal repository.